**Carrying custom instructions over to Claude Code GitHub Action v1**

Most options that move into `claude_args` during the upgrade from `@beta` to `@v1` of the Claude Code GitHub Action keep a recognizable name: `max_turns` corresponds to `--max-turns`, and `model` to `--model`. Custom instructions are the exception, so searching for a matching flag name won't find one. The flag that replaces the beta `custom_instructions` input is `--append-system-prompt`.

```yaml
- uses: anthropics/claude-code-action@v1
  with:
    claude_args: '--append-system-prompt "Keep commits small"'
```